Dana, a warehouse shift supervisor, has decided to look for a new job after eight years with the same employer. She already uses Claude and wants to know whether something exists there to help her keep a job hunt in order, and who stands behind it before she tries it.

The Claude marketplace lists a plugin for this purpose called Parcel. Its listing opens with the line "Organize your job search." Two details on the page answer Dana's question about its origin: Parcel was made by Simon Ho, and it carries the label "Anthropic verified".

To look it up, Dana can go to the plugin's page at https://claude.com/marketplace/plugins/parcel, where the name Parcel, the maker Simon Ho and the "Anthropic verified" mark all appear alongside the description of what the plugin does for job seekers.